A recipe importer turns cooking blog posts into structured records over several turns. One reply fails to match the required format, so the developer starts a fresh server-side conversation, then notices that the faulty reply came along in the history.

The importer uses message threads on the Claude API, a beta feature (header `message-threads-2026-08-12`) where a create request stores a conversation and continue requests extend it. On models later than Claude 5.5, a mismatched response can stop with `schema_enforcement_failed`. To recover, send a new request with `"thread": {"type": "create"}`, plus `system` and `tools`, whose `messages` leave out the bad response and end with your own last message.

The SDK thread helper needs a manual check here, because it can keep the faulty response. Look at the helper's params: if they end with that `assistant` message, delete it from `messages` before you create the new thread.